**Q: I've run an in-house trademark group for years, and we have firm rules on who approves which letters. What does the longer ip-legal interview cover that the short one doesn't?**

The 15-minute full setup of the cold-start interview in the claude-for-legal ip-legal plugin adds six things to the 2-minute version:

- your real enforcement posture, classed as aggressive, measured or conservative, with actual triggers
- an approval matrix for each letter type
- a brand watch list and watch service
- an acceptable-use policy for OSS (open source software)
- an outside-counsel roster
- a portfolio register

The approval matrix is where your sign-off rules fit. The quick setup uses working defaults for approval thresholds instead.